`output_config.format` and `strict: true` switch on the two features that together form structured outputs in the Claude API. The first enables JSON outputs, which control the format of Claude's response; choose it when your code parses the reply. The second enables strict tool use and is set on a tool definition; choose it when the arguments Claude passes to that tool must match the tool's schema. In a CMEK organization, neither feature is available for Claude Fable or Claude Mythos models.